A developer writing a Python terminal client for a Claude Managed Agents code-review bot has started tracking which text fragment belongs to which block. She wonders whether she must write that logic herself.

Every SDK supporting event deltas (beta), the live previews of agent text, ships an accumulator helper that handles the `index` bookkeeping (`Index` in C# and Go). In the Python SDK it is `accumulate_managed_agents_event`, and she keeps the map by event ID:

```python
# on an event_delta
preview = accumulate_managed_agents_event(
    previews.get(event.event_id), event
)
if preview is not None:
    previews[event.event_id] = preview
```

If she needs custom bookkeeping, a manual pattern works in any language. Preview text lives in a temporary map keyed by `(event_id, index)`, the buffered event counts as the record, and the two are reconciled for each model request.